Every month, Gerald, the finance lead at a small software firm, sees the hosting invoice climb while customer traffic stays flat. He suspects that some services have been given far more computing power than they use, but he cannot tell which ones.

Control Plane, a plugin on the Claude marketplace, lists a check for this problem. It compares used against reserved CPU and memory, and the listing says this finds the over-provisioned workloads inflating a cloud bill. An over-provisioned workload is an app with more capacity reserved than it actually uses. The method is a side-by-side look at two amounts: what a workload has set aside and what it consumes. For Gerald, the workloads where reserved CPU or memory far exceeds use are the ones to raise with his engineers.